Ravi, a freelance developer, has a Python-only prototype that lets a model search through a Model Context Protocol (MCP) server's tools instead of reading the whole list. It has no demo and no setup notes. He would like to contribute it to the community and asks what a contribution should contain.

The repository of the MCP Progressive Disclosure Working Group, modelcontextprotocol/progressive-disclosure-wg, houses experimental extensions for different approaches to organizing MCP primitives (Tools, Resources, Prompts, Tasks). Extensions there SHOULD support at least Python and TypeScript implementations, and they SHOULD include two further things:

1. End-to-end working demonstrations.
2. Detailed instructions for how others can integrate with them.

To meet that guidance, Ravi would add a TypeScript implementation next to his Python one, build a demonstration that works from start to finish, and write integration instructions.